**Some of our people leave Claude Desktop open for weeks. If I push a new managed config, will they ever pick it up, or do I have to chase them to restart?**

You mostly won't need to chase them. A running Claude Desktop on third-party (3P) app re-checks its configuration on an interval set by `configRecheckIntervalMinutes`, which defaults to 10 minutes. When it finds that the managed configuration changed, it prompts the user to restart for most settings, and it makes the restart mandatory after `relaunchEnforcementHours`, 24 hours by default.

Re-checking a managed configuration needs Claude Desktop 1.46388.1 or later. If your devices fetch their configuration from a bootstrap server, the same re-check and the same restart window apply to a changed bootstrap response.